# Actors in Claude Compliance API activity records

`GET /v1/compliance/activities`, part of the Claude Compliance API, returns records in a `data` array. A record's `type` says which activity occurred and which extra fields accompany it. Records such as `abuse_decision_received` also hold an `actor` object, whose own `type` describes who or what acted.

**People and credentials.** Five actor types report both `ip_address` and `user_agent` alongside an identifier:

- `user_actor`: `user_id` and `email_address`
- `unauthenticated_user_actor`: an optional `unauthenticated_email_address`
- `api_actor`: `api_key_id`
- `admin_api_key_actor`: `admin_api_key_id`
- `service_account_actor`: `service_account_id`

**Automation, agents and Anthropic.** A `system_actor` is automated background processing by Anthropic systems, running with no user or customer credential; its optional `service` field names the process when that is known. An `agent_actor` is an agent working under its own identity instead of a user's, identified by an `agent_id` like "cagt_01HX...". An `anthropic_actor` may include an `email_address`. A `scim_directory_sync_actor` has `directory_id` and `workos_event_id`, plus an optional `idp_connection_type`.

**External identities.** Two types with similar names need care. A `federated_identity_actor` is an external workload that authenticated with a verified OIDC token, and the record carries the verified claims from the presented JWT: `issuer`, `subject` and, optionally, `audience`. A `federated_actor` is an external identity vouched for by a trusted provider, either a cloud-provider gateway or a federation issuer the customer registered. It acts without any Anthropic-provisioned account or service account, and its `provider` object is of type `aws`, `azure`, `gcp` or `oidc`.